The SDK Key and SDK Secret of the Zoom Meeting SDK are credentials obtained from the Zoom Marketplace. The signature, a related concept, is a JWT signed with the SDK Secret. The Zoom plugin's `build-zoom-meeting-sdk-app` skill lists these among its key concepts and warns never to expose the SDK Secret in client code, so signatures should be generated server-side.